**Reference card: `user_profile_id` on Amazon Bedrock**

On Amazon Bedrock, a user profile ID attributes a Claude request to an end customer, and it travels in the request body. A request that lacks the ID is not attributed.

**Supported surfaces.** User profiles work on Claude in Amazon Bedrock (`bedrock-mantle`). On Claude on Amazon Bedrock (`bedrock-runtime`), they work with the Messages API, `InvokeModel`, and `Converse`, whether or not the request streams.

**Access types.** A profile's access type can be `application` or `passthrough`. Both work on Amazon Bedrock, as they do on Claude Models on Google Cloud (Google managed).

**Python SDK for `bedrock-mantle`.** Pass the ID as an argument, and the latest client puts it in a top-level body field:

```python
from anthropic import AnthropicBedrockMantle

client = AnthropicBedrockMantle(aws_region="us-east-1")

message = client.messages.create(
    model="anthropic.claude-opus-5-5",
    max_tokens=1024,
    messages=[{"role": "user", "content": "Hello, Claude"}],
    user_profile_id="uprof_011CZkZCu8hGbp5mYRQgUmz9",
)
```

**`InvokeModel`.** The field sits at the top level of the body. The other body fields are omitted here:

```json
{
  "user_profile_id": "uprof_011CZkZCu8hGbp5mYRQgUmz9"
}
```

**`Converse`.** The field is nested one level down, inside the body's `additionalModelRequestFields` object. Again, the other fields are omitted:

```json
{
  "additionalModelRequestFields": {
    "user_profile_id": "uprof_011CZkZCu8hGbp5mYRQgUmz9"
  }
}
```

**When to omit the ID.** There are two cases. Claude Opus 4.1 is the one model on Amazon Bedrock that doesn't accept a user profile ID, and a request for it that carries the ID can fail with a `400`. Batch inference jobs are the other case, so leave the ID out of them too.